**Items packaged with a kernel, compiler or interpreter under GPLv3**

An executable may depend on an essential operating system part such as the kernel or window system, on the compiler that produced it, or on the object code interpreter that runs it. The GNU General Public License v3.0 calls each a "Major Component". Something normally packaged with one but not part of it, other than the work as a whole, may serve only to let the work use that component or to implement a Standard Interface whose implementation is public in source form. Such items are the work's "System Libraries". Anthropic's anthropics/skills repository reproduces this license for FFmpeg 7.0.2.